A construction-software vendor runs a punch-list app whose logins pass through WorkOS and an equipment-scheduling backend secured with Spring Security. Both expect RS256, and both turn away users who arrive with a Claude account. Sign in with Claude (beta) issues ID tokens signed with ES256 until an app is switched in the Claude Console, so each product has to be told to expect ES256. In WorkOS, the developer opens the OIDC connection's **Advanced settings** and sets the WorkOS **ID token signing algorithm** to ES256. That is WorkOS's own setting, separate from the identically named one in the Claude Console. In Spring Security, the developer configures a resolver that returns ES256 as the expected algorithm. Spring's Advanced Configuration page for OAuth 2.0 login (https://docs.spring.io/spring-security/reference/servlet/oauth2/login/advanced.html) is the reference for that step.